**"Allow this action" in Claude in Chrome**

"Allow this action" is an option on the "New permissions required" prompt, which Claude in Chrome (available on paid plans) shows on websites that need approval for every action. It grants permission for a single action only, so Claude asks again for the next action on that site. This is the safest option when using the extension, because you can review and approve each of Claude's actions.